A freelance consultant is preparing a rival profile for a client that sells scheduling software, and the client would like the other company to look as bad as possible. She needs a structure that keeps the profile fair.

The battlecard in the competitive-brief skill of Anthropic's marketing plugin, a one-page competitor reference for sales and marketing teams, titles one section "Strengths (Be Honest)." It covers where the competitor genuinely competes well, what customers like about it according to reviews, and the features or capabilities where it leads.

Its counterpart, Weaknesses, covers consistent customer complaints from reviews, technical limitations, gaps in the offering and areas where customers report dissatisfaction. Both sections draw on reviews, so the consultant can base praise and criticism alike on what customers wrote. The word "consistent" points her to complaints that recur rather than a single angry post.